**Simulating a Zoom event against a local webhook handler**

A Zoom webhook handler can be checked by hand by POSTing a simulated event to its `/webhook` route. The Zoom plugin for Claude describes a request with three headers: `Content-Type: application/json`, `x-zm-signature` (sample value `v0=test`) and `x-zm-request-timestamp` (filled by `$(date +%s)`). The `payload` holds `account_id` and an `object`, shown here with sample data:

```json
{
  "event": "meeting.started",
  "payload": {
    "account_id": "abc123",
    "object": {
      "id": "123456789",
      "uuid": "abcd-1234-efgh",
      "topic": "Test Meeting",
      "host_id": "xyz789"
    }
  }
}
```

The tool that sends it is curl, and the simulated event is `meeting.started`.